**Reporting Claude API costs in US dollars**

A finance report that copies cost figures straight from Anthropic's Usage & Cost Admin API overstates spending a hundredfold. US dollars come from one division by 100, applied to the `amount` field of every `cost_report` result. The cost CSV export in the Claude Cookbook stores the outcome under `amount_usd`. In the Python below, `result` is one entry from a time bucket's `results` list, and `float` makes a string value numeric first.

```python
amount = float(result.get("amount", 0))
row = {"amount_usd": amount / 100}
```